**My integration test asserts that every Claude API response reads tokens from the prompt cache, and it always fails on message one. Bug in my setup?**

The assertion is too strict. On the opening turn of a conversation, the prompt cache is being written rather than read, so `usage.cache_read_input_tokens` is normally zero. Cache diagnostics stays quiet on that turn as well: you opt in with `"previous_message_id": null`, there is no earlier Messages API request to compare, and the response's `diagnostics` field always comes back `null`. Neither result needs troubleshooting. Start your cache-read assertion on the second turn, once you pass the first response's `id` as `previous_message_id`. From then on, the diagnostics result and the cache read count can be read together.